When a project is more complex or ambiguous, a user of Fiverr's MCP in Claude has an option beyond searching for freelancers directly. The user can hand over a brief and be matched with suitable freelancers or teams, though signing in to a Fiverr account may be required to submit it. The matching is done by Mira, Fiverr's AI headhunter.